An engineer building his own AI agent wants it to reach many outside applications, and he asks where to find ready-made integrations that don't depend on the Claude app. The place to look is the MCP Registry. According to Anthropic's October 31, 2025 article "What is Model Context Protocol?", an ecosystem of MCP servers exists outside of Claude on this open-source registry. The Model Context Protocol (MCP) is an open standard with two sides: applications expose their tools and data through MCP servers, and agents connect to them through MCP clients. Because MCP servers published by developers or companies are compatible with any MCP client, the engineer can build an MCP client into his agent and then connect it to servers from the MCP Registry.